**A complaint ticket is data until a browser parses it**

Bug reports and logged conversations make valuable test cases for a Claude-powered app, but their contents were typed by other people and can include markup. Insert one containing a `<script>` into a homemade HTML template, and the reviewer who opens the page may execute it. Ad-hoc pages are therefore ruled out for input review. Cases stay in markdown, or they pass through the component that applies escaping, sanitizing and sandboxing to case text: the report builder in `/claude-api build-eval`.